A user who already belongs to a Workspace in an Anthropic organization can have that membership brought under Terraform by importing it. The membership is identified by two IDs written as one string, with the workspace ID before a slash and the user ID after it, in the form `<workspace_id>/<user_id>`. Passing that string to `terraform import` loads the membership into the Anthropic Terraform provider's `anthropic_workspace_member` resource.

```shell
terraform import anthropic_workspace_member.example_workspace_member '<workspace_id>/<user_id>'
```